With limited time to improve an unreliable analytics agent, a consultant advising a media company asks where effort pays off most. Anthropic's data team answers from its own experience with self-service analytics on Claude. In its June 2026 article, it says its greatest gains came from addressing each of three failure modes. The first move is collapsing ambiguity into a single governed answer. The second is making that answer easily discoverable. The third is flagging when either has gone stale. This matches how the team frames the field: analytics accuracy is a context and verification problem, not a code generation issue, and there is often only one correct answer from one correct source. The team offers this conclusion whatever route a company takes, so the consultant can check the client's setup against all three.